**A trailing slash is rarely the culprit**

An agent declares `https://api.githubcopilot.com/mcp/`, its credential was stored without the final slash, and its MCP calls won't authenticate. The slash isn't the reason. Claude Managed Agents (beta) strips trailing slashes and default ports and lowercases scheme and host on both sides before comparing. Three differences do survive and block a match: another path, another subdomain, or a non-default port. Look for those between the agent's `mcp_servers[].url` and the vault credential's `mcp_server_url`, which have to point to the same server.